Removing an entire Claude Managed Agents session (beta) is a different operation from detaching one of its resources or deleting the environment it references. It requires just the session's ID, the same `session.ID` that `client.Beta.Sessions.New` returned at creation. Go programs built on the Anthropic Go SDK do it through `client.Beta.Sessions.Delete`, with empty params.

```go
if _, err := client.Beta.Sessions.Delete(ctx, session.ID, anthropic.BetaSessionDeleteParams{}); err != nil {
    panic(err)
}
```